Never, or only before any output: those are the two possible retry behaviors for a streamed refusal on Claude Haiku 5.5. "Never" applies to Ruby, Java, C#, and TypeScript. "Only before any output" applies to PHP, Go, and Python. The reason is a missing credit token, which Claude Haiku 5.5 refusals don't carry. Both behaviors belong to client-side fallback, the SDK middleware in beta on the Messages API, so streaming code that uses it should still inspect the stop reason.